Stargazers using a backyard astronomy app ask about newly reported comets and want some arithmetic done on the results. The developer is pricing a rented machine that would search the web and run scripts on Claude's behalf.

Server tools already cover both needs. In Claude for Foundation Models, the beta Swift package that serves Claude through Apple's Foundation Models framework on the OS 27 betas, there are three: web search, web fetch, and code execution. They execute on Anthropic's infrastructure inside a single round trip, and the framework has nothing to call on the device. They are configured for each model through `serverTools:`:

```swift
let model = ClaudeLanguageModel(
  name: .sonnet5,
  auth: auth,
  serverTools: [
    .webSearch(maxUses: 5),
    .codeExecution,
  ]
)
```

This gives Claude Sonnet 5 web search, with `maxUses` set to 5, plus code execution. The `auth` value is the app's credential, such as `.appAttest` or `.proxied`.